**My shared request builder attaches `block_binding` to everything. Most calls work, but the Claude Sonnet 5.5 ones with `"between_tools"` thinking fail. Why?**

Those two can't be sent together. On Claude Sonnet 5.5, the thinking type `"between_tools"` takes the place of `"disabled"`, and it doesn't accept `block_binding`. A request that carries both returns a 400, so your builder has to leave `block_binding` off in that mode.

The consequence is that `drop_block`, the mode that drops thinking blocks invalidated by an edited history, isn't available there. Your harness has two ways to cope. It can keep the history append-only, adding new turns and never changing earlier ones. Or, when it does edit a turn, it can strip the thinking blocks from that edited turn onward before sending the request.